Fatima maintains a small helper function that adds the same API version header to every Claude request her agency sends, whichever cloud it goes to. A new client uses the Google-managed option on Google Cloud, and she is checking whether the helper applies.

This platform is the exception. In Anthropic's Google Cloud (Google managed) example for the beta Create a Message endpoint of the Messages API, the version is a field in the JSON body, and no `anthropic-version` header is sent:

```json
{
  "anthropic_version": "2026-10-21",
  "max_tokens": 1024,
  "messages": [{"role": "user", "content": "Hello, world"}]
}
```

The examples for Claude Platform on AWS, Anthropic-managed Google Cloud and Microsoft Foundry use the header form, `anthropic-version: 2026-10-21`. The body field is spelled with an underscore and the header with a hyphen. Her helper gets one branch that writes the body field for Google-managed requests.